Admin reads of group information are logged by the Compliance API along with changes. An admin who views the list of RBAC groups generates `group_list_viewed`, and one who views an RBAC group's members generates `group_member_list_viewed`. As for changes, adding one or more members to a group is `group_member_added`. Creation and deletion of a group, by an RBAC admin or through SCIM provisioning, appear in `GET /v1/compliance/activities` as `group_created` and `group_deleted`.